Marisol maintains a help search for a furniture retailer's support agents. Her pipeline queries two indexes, a vector index and a BM25 index, and merges their results into one list. The right passage is usually in that list, but often in third or fourth place.

LLM-based re-ranking with Claude fits here, as taught in the Claude Academy course "Claude with Amazon Bedrock". Re-ranking is a post-processing step, so Marisol's existing retrieval stays in place. The new step runs after the vector and BM25 results have been merged: her code sends those search results to Claude along with the agent's question, and Claude reorders them by relevance to that question. Her pipeline continues with the reordered list. The extra step increases latency, because the pipeline waits for Claude's response.